**Q: We've put off a big migration for years. Is there any evidence that Claude Code speeds up that kind of project?**

There is evidence from a study of four U.S. organizations. The IDC Business Value Solution Brief for Claude Code, which Anthropic sponsored, found that code modernization and migration initiatives happened over 50 percent faster on average with Claude Code. According to the study, long-deferred migrations were now within reach for these organizations. IDC had found that the same enterprises were under sustained pressure to modernize aging systems, and modernization was among the kinds of work that received freed capacity. Anthropic shared the findings on December 3, 2026.